Getting a key for pulling Claude Enterprise analytics into outside tools requires the Primary Owner; no other role can do it. That person opens Organization settings > API and switches on the Analytics API entry in the APIs area. Next, in the Keys area, they click "+Create key" and choose `read:analytics` as the scope. The result is an Analytics API key.